**I've started using Anthropic's Data Analyst plugin and keep seeing build-dashboard in the skill list. What kinds of jobs is it actually for?**

The build-dashboard skill in the `data` plugin (from the anthropics/knowledge-work-plugins repository) names four situations where it should be used. The first is creating an executive overview with KPI cards, which are small panels showing headline numbers. The second is turning query results into a shareable, self-contained report. The third is building a team monitoring snapshot. The fourth is any case where you need multiple charts with filters in one file that opens in a browser. If you have run a query and want colleagues to explore the results by opening one HTML file, that falls under the second use.